A URL source lets a Claude API citations request refer to a PDF on the web without embedding the file. Its documented shape has two fields only: `type`, set to `"url"`, and `url`, the address of the PDF. It is placed in the `source` of a `document` block that has citations turned on.

```json
{
  "type": "document",
  "source": {
    "type": "url",
    "url": "https://assets.anthropic.com/m/1cd9d098ac3e6467/original/Claude-3-Model-Card-October-Addendum.pdf"
  },
  "citations": { "enabled": true }
}
```